The header `anthropic-beta: ce-claude-code-managed-settings-2026-10-06` is required on every request to the Claude API's Get RBAC Group Claude Code Managed Settings endpoint, which retrieves an RBAC Group's Claude Code managed settings. Leaving the header out produces a `404` response. The same `404` comes back when the calling organization is not enabled for this beta. The Claude Code Managed Settings API that contains the endpoint is available to Claude Enterprise organizations only.